**Registering through the Agent Proxy is the preferred setup**

Registration through the self-hosted Agent Proxy is the mode that Claude Code self-hosted runners should keep wherever possible. The alternative, registering directly with Anthropic, requires the runner to have direct access to the Anthropic API. For as long as that access stays open, the sessions on the runner can also reach the Anthropic API without going through the proxy.